After filling in domain lists and a location for web search, infrastructure engineer Kwame moves on to his agent's write tool and expects a similarly long set of options.

There are far fewer. In the Anthropic Terraform provider's `anthropic_beta_bedrock_agent` resource, a Managed Agents agent on Amazon Bedrock, the block `tools.agent_toolset_20260401.configs.write` has only two attributes, and both are optional. The Boolean `enabled` sets whether the tool is enabled and available to Claude, overriding the toolset's `default_config` setting. The `permission_policy` attribute controls whether the tool's calls are auto-approved or require confirmation.

```terraform
write = {
  enabled           = true
  permission_policy = { always_ask = {} }
}
```

This example uses everything the block offers. Attributes such as `allowed_domains` and `user_location` belong to `web_search` and are not part of the `write` config.